Adding Agent Skills or container reuse to a Go application does not require moving calls to `client.Beta.Messages.New`. Loading skills and returning a container id are both done on the standard Messages API method, `client.Messages.New`. The Anthropic Go SDK exposes them as the `OfContainers` and `OfString` variants of `Container`, neither of which is beta. This call shows the second variant, with `id` taken from an earlier response:

```go
response, err := client.Messages.New(ctx, anthropic.MessageNewParams{
    Model:     "claude-opus-5-6",
    MaxTokens: 16000,
    Container: anthropic.MessageCreateParamsContainerUnion{OfString: anthropic.String(id)},
    Tools:     tools,
    Messages:  messages,
})
```